**How to find who took over a Claude Security scan project with the Claude Compliance API**

A scan project in Claude Security can be handed to a member of the organization. The activity feed of the Claude Compliance API records each handover as `claude_security_scan_project_ownership_transferred`, whose object is `ClaudeSecurityScanProjectOwnershipTransferred`.

1. Request the feed filtered to that type:

```
GET /v1/compliance/activities?activity_types[]=claude_security_scan_project_ownership_transferred
```

2. Continue paging until `has_more` is `false`. A page can hold fewer than `limit` activities while more remain.

3. Match your project on `scan_project_id`, a value like "spj_...". This field is required, along with `workspace_id`, `actor` and `new_owner_id`.

4. Read `new_owner_id` for the person who became the owner, shown as "user_...".

5. Check `previous_owner_id` for the person who held the project earlier. The field is optional, and a project that had no owner before the transfer produces an activity without it.

6. Read `access_via` to learn how the actor was authorized to make the transfer:

- "owner": the actor was the scan project's owner before the transfer.
- "organization_admin": the actor is an administrator of the organization's security scanning.
- "organization_capability": the actor used one of the organization's all-projects capabilities, such as "Manage all projects". These capabilities apply to every project in their workspace.
- "unspecified": the remaining permitted value.

When no project relationship was involved, `access_via` is absent. The values "member" and "organization_share" never appear on a transfer, although they exist on `claude_security_scan_project_asset_updated`, the activity for a change to a repository's scan settings.